**Most frontline applicants chose the AI over a human**

A majority of frontline applicants opt to talk to an AI tool rather than a person, according to Fountain's own reports as relayed by Will Jensen of Fountain in an Anthropic case study. Applicants can finish the screening process when it suits them, since the interface has no time constraints and is available at any hour. The tool on Fountain's workforce management platform is its AI Recruiter, which Claude powers.